**`--load-baseline` and `--load-max-regression` in the MCP Inspector CLI**

`--load-baseline` points an MCP Inspector CLI load test at a previously saved summary, and `--load-max-regression` sets how much worse the new run may be. Using them takes two steps. First, run the load with `--format json` and redirect the output to a file. Second, repeat the identical run with both flags:

```bash
mcp-inspector --cli <server> --method tools/call --tool-name search \
  --tool-arg query=mcp --load --load-duration 30 --format json > baseline.json

mcp-inspector --cli <server> --method tools/call --tool-name search \
  --tool-arg query=mcp --load --load-duration 30 \
  --load-baseline baseline.json --load-max-regression 10%
```

The second command fails if any compared figure is more than 10% worse.